**New to this: what is the "data retention exemption" that a vendor's link can get us? I thought some Claude models always had to retain data.**

Some models do require data retention, and Anthropic calls them Covered Models. The exemption lets Covered Models run under your vendor's Legacy zero data retention (Legacy ZDR) for the requests you send through its product, once Anthropic approves your company's application from the vendor's link.

It depends on the vendor in two ways: the vendor must have Legacy ZDR, and it must have finished its own steps with Anthropic. If either is missing, the exemption doesn't apply. Cyber Verification Program requests also fall outside it, and approval through a vendor covers only your company's internal use.